An airport kiosk has a button for local conditions, and pressing it must always trigger the live weather lookup, never a reply written without it. The developer uses the Python SDK with Claude Opus 5, a model that accepts forced tool use.

She names the tool in `tool_choice` with type `tool`:

```python
client = anthropic.Anthropic()

tools = [{
    "name": "get_weather",
    "description": "Get the current weather in a given location",
    "input_schema": {
        "type": "object",
        "properties": {
            "location": {
                "type": "string",
                "description": "The city and state, e.g. San Francisco, CA",
            }
        },
        "required": ["location"],
    },
}]

response = client.messages.create(
    model="claude-opus-5",
    max_tokens=1024,
    tools=tools,
    tool_choice={"type": "tool", "name": "get_weather"},
    messages=[{"role": "user", "content": "What's the weather like in San Francisco?"}],
)
```

The `name` in `tool_choice` matches the definition in `tools`, and Claude Opus 5 must call `get_weather`. The response begins with the `tool_use` block. The model ID matters here: the same request sent to Claude Opus 5.5 or Claude Opus 5.6 returns a 400 error.